**Q: Why can't Claude Haiku 4.5 advise itself? Other models seem able to pair with themselves in the advisor tool.**

The advisor has two bars to clear. With the advisor tool (beta), where an executor model doing the work consults an advisor model for strategic guidance, the advisor must in general be at least as capable as the executor and also at least as capable as Claude Sonnet 4.6. Matching the executor is only half the requirement, and Claude Haiku 4.5 isn't on its own list of accepted advisors.

Treat that rule as orientation, because the exact set is defined separately for each executor model. Model names can mislead: a Claude Opus 4.8 executor accepts Claude Sonnet 5.5 as advisor but not Claude Opus 4.6. An invalid pair returns a `400 invalid_request_error`.